**Taking someone off a private Claude project**

*A teammate moved to other work. How do I cut their access to our private Claude project, and does the person who created it have to do it?*

It doesn't have to be the creator. On Claude Team and Enterprise plans, a project member who holds the "Can edit" permission level can remove someone from a private project:

1. Open the project's "Share" menu.
2. Click the role shown to the right of the member's name.
3. Choose "Remove access."

Once removed, the person can no longer get into the project or reach its content.